Wind-turbine technicians read repair guidance on tablets with patchy coverage. When the link returns, the developer's code tries to ask for "the text fragments I missed" and finds no way to do it.

In Claude Managed Agents, missed live-preview deltas (`event_delta` events of partial text) cannot be re-requested. What can be recovered are the buffered events emitted during the gap, such as the complete `agent.message`. The consolidation pattern does this: reopen the stream, fetch history, and dedupe by event ID. In Python:

```python
stream = client.beta.sessions.events.stream(session_id=session_id)
history = client.beta.sessions.events.list(session_id=session_id)

seen = set()
for ev in history:
    if ev.processed_at:  # unprocessed events arrive later on the stream
        seen.add(ev.id)
        show(ev)  # the app's own renderer
for ev in stream:
    if ev.id not in seen:
        seen.add(ev.id)
        show(ev)
```

The half-shown guidance is replaced by the buffered message with the matching `id`.